Elliot is building an internal page that shows plugin authors what is wrong with their entries in the company's claude.ai marketplace. He needs each problem tied to a plugin name and a code.

The report from Validate Plugin Marketplace Repository (`POST /v1/organizations/plugin_marketplaces/validate_repository`) is structured that way. Each `plugin_errors` entry has `name`, `error` and `error_code`. Each `plugin_warnings` entry has `name` and a `warnings` list, whose items hold `error_code` and `message`. This excerpt of a report shows the shapes:

```json
{
  "manifest_error_code": "marketplace_sync_manifest_not_found",
  "plugin_errors": [
    {
      "error": "error",
      "error_code": "marketplace_sync_plugin_missing_manifest",
      "name": "name"
    }
  ],
  "plugin_warnings": [
    {
      "name": "name",
      "warnings": [
        {
          "error_code": "marketplace_sync_zipball_symlink_dangling",
          "message": "message"
        }
      ]
    }
  ]
}
```

The three codes are examples of a manifest error, a plugin error and a warning. Elliot's company must be a Claude Enterprise organization, as the Plugins API is unavailable to Claude Platform (Claude Console) organizations and those with HIPAA readiness enabled.